A manufacturer buying a maintenance-assistant product tells the vendor that it wants retained Claude conversations in its own storage, under its own encryption key. The vendor's engineer sketches a nightly job to copy files from the shared bucket.

Enterprise Frontier Safeguards (EFS), in beta on Claude Models on Google Cloud (Google managed), has a direct route for this. Ordinarily all end customers in the vendor's project share a bucket and key for each region. For a customer who holds its own, the vendor first asks its account team for the full steps. It then sets the key and bucket on the manufacturer's user profile, the record that identifies that end customer, using the data controls API, which is also in beta. Safety Cases for the manufacturer, raised when automated review finds possible misuse, go to the manufacturer's bucket.